**Q: We just moved to Claude Enterprise. I was told the BAA comes bundled with the plan, so we're already covered, right?**

No. A standard Claude Enterprise plan does not include Business Associate Agreement (BAA) coverage until the organization's Primary Owner acts. The Primary Owner opens the HIPAA-ready Claude Enterprise organization settings, goes to "Data and privacy," and activates HIPAA compliance. Anthropic's BAA can be accepted directly during that activation. Both steps, activating HIPAA compliance and accepting the BAA, are required for Claude Enterprise features to be covered. Claude Code (local mode) and Claude Cowork (local mode) need one more step: the Primary Owner must also apply the HIPAA configuration to both products.